**The Tasks tab in the MCP Inspector: when it appears**

The **Tasks** tab of the MCP Inspector is gated differently in each protocol era. On a legacy connection (MCP before revision 2026-07-28), it is shown when the server advertises `capabilities.tasks`. On a modern connection (as of 2026-07-28), tasks are an extension, and the tab is shown only when the server advertises `io.modelcontextprotocol/tasks`, defined in SEP-2663. Tasks differ more between the two eras than any other feature, and this gating rule is part of that difference.